A chess club's game-review app has Claude run Python over members' match records. The developer's prompt begins by telling Claude to fetch a third-party chess package from the internet, and that step fails on every attempt.

Retrying will not fix it. In the Claude API's code execution tool (`code_execution_20260120`), no package can be installed at runtime, because the container has no internet access. Code that Claude runs there is limited to the Python libraries that come pre-installed, which include pandas, numpy, scipy, matplotlib and sqlite3.

The developer can drop the install step and ask for analysis built on those libraries, such as win rates by opening computed with pandas. For logic that depends on the chess package, a user-defined tool is an option: the app runs the function itself when Claude sends a `tool_use` block, then returns the output in a `tool_result` message.